A developer maintains a PHP web shop whose product-description generator calls Claude through the Anthropic PHP SDK, the library kept in the repository `anthropics/anthropic-sdk-php`. The project still runs on an older release of the library, and she wants to move it to the new major release. She clones the repository and looks through it for a list of changes to make, but the migration file there holds only a pointer elsewhere and no steps of its own.

What she needs is the migration guide in the Claude API docs. The Anthropic PHP SDK has a version 1, and that guide is where the upgrade to it is documented. To upgrade her shop to version 1 of the PHP SDK, she opens the migration guide in the Claude API docs and follows it.